**How the Sentry autofix host receives a webhook**

A 202 response is what the webhook route of the Sentry autofix quickstart (`managed-agents/sentry-autofix` in `anthropics/claude-quickstarts`) returns, and its other duties are checking the delivery's signature and filtering deliveries. Two TypeScript files in the host share this work. Signature handling and reading the webhook's payload belong to `src/sentry.ts`. The route itself, with its signature check, its filtering and its 202, is defined in `src/app.ts`.